# Incident Write-Up (Illustrative): A Tracing Setup for Claude in TypeScript with No Propagator

**Situation.** A service calls the Claude API from two places: a module built on the Anthropic TypeScript SDK and an older script that makes raw HTTP requests. The team wanted API spans, the OpenTelemetry records of the API's side of a request, linked to its own traces. A trace is a tree of related spans.

**What the setup file contained.** It had two global registrations. `trace.setGlobalTracerProvider` registered the tracer provider, and `context.setGlobalContextManager` let SDK spans nest under the service's spans.

**What it lacked.** The third registration, `propagation.setGlobalPropagator`, was absent. A propagator writes trace information into request headers, and the SDK relies on the registered one for the `traceparent` and `baggage` headers. The author had assumed that `TracerProvider` from `@opentelemetry/sdk-trace` installs one. It does not.

**Fix for the SDK module.** Both W3C propagators were combined in a `CompositePropagator` and registered together:

```typescript
import { propagation } from "@opentelemetry/api";
import {
  CompositePropagator,
  W3CBaggagePropagator,
  W3CTraceContextPropagator,
} from "@opentelemetry/core";

propagation.setGlobalPropagator(
  new CompositePropagator({
    propagators: [new W3CTraceContextPropagator(), new W3CBaggagePropagator()],
  }),
);
```

**Fix for the raw HTTP script.** Code that bypasses the SDK, whether through raw HTTP or through another client, puts the active span's trace context into its outgoing headers itself. The script gained this line before each request, where `headers` holds the request headers:

```typescript
new W3CTraceContextPropagator().inject(context.active(), headers, defaultTextMapSetter);
```

That line depends on two packages, `@opentelemetry/core` and `@opentelemetry/api`.

**Follow-up.** The team's setup notes now list the three global registrations with the job of each: provider, nesting and headers.